**After I change the budget, do I need to nudge the agent to continue?**

*My Claude Managed Agents session went idle with `stop_reason: budget_reached`. I figured the recipe was to fix the budget and then post a "please continue" message to wake it. Is the second step required?*

It isn't. An accepted update to the session's budget resumes the paused work automatically, with no follow-up event from you.

The budget update is also the only lever you have. No event you send resumes a session paused at its cap: a `user.message` there gets a 400, a `user.interrupt` is accepted and ignored, and tool results or confirmations merely settle pending asks. Change the budget to a value above the consumed list cost, or remove it, and the work carries on.